Messages returned by Get chat messages in the Claude Compliance API include a `generated_files` array and an `artifacts` array. They serve as the check for a generated file ID or artifact ID that returned 404 while its chat is not deleted: look for the ID in those arrays. A file that no longer appears there might have been deleted on its own.